**`credential_host_restricted`: search order for the blocking entry**

`credential_host_restricted` (`400`) on a credential request is caused by a domain entry that blocks a host. With the Claude Tag API (beta, Claude Enterprise organizations only), search in this order:

1. List your Bundles and read the domain entries of each.
2. Look for a block entry that matches the host. Entries that require approval appear as block entries too.
3. If nothing matches, look in claude.ai, because the API doesn't list Bundles that Claude Tag manages.
4. If claude.ai doesn't show it, ask your Anthropic account team.